The workspace ARN is the resource through which access to a workspace is controlled on Claude Platform on AWS. AWS IAM policies that reference it grant or deny access, and they replace per-workspace member management, since adding or removing users from individual workspaces is not available. The ARN has this form:

```text
arn:aws:aws-external-anthropic:{region}:{account-id}:workspace/{workspace-id}
```

IAM also governs membership of the organization as a whole. The Admin API isn't the tool for that task, and parts of it are not currently available on this platform.